The Title VII hostile work environment template, used by the claim-chart skill in Anthropic's claude-for-legal repository, draws its baseline from *Harris v. Forklift Systems, Inc.*, 510 U.S. 17 (1993). Its five elements are membership in a protected class; unwelcome harassment; harassment based on a protected characteristic; harassment severe or pervasive enough to alter the conditions of employment and create an abusive working environment; and employer liability. Liability depends on who the harasser was: a supervisor under *Faragher/Ellerth*, a coworker under *Vance v. Ball State University*, 570 U.S. 421 (2013).